An IT administrator at an engineering firm is preparing Ubuntu workstations. The engineers want Claude to execute commands on those machines, and he needs a checklist.

Running commands locally through Claude Cowork or Unified Claude in Claude Desktop on Linux (beta) depends on virtualization, since Cowork runs code on a computer inside an isolated virtual machine. Each workstation needs three things:

1. **Hardware virtualization (KVM).** If Cowork reports it unavailable, enable it in the BIOS or UEFI settings and restart.
2. **Permission to use virtualization.** Each user joins the KVM group with `sudo usermod -aG kvm $USER`, then logs out and back in.
3. **QEMU and its supporting packages.** Installing Claude Desktop from Anthropic's apt repository pulls them in automatically.

Users whose unified Claude tasks run only in the cloud don't need virtualization. Cowork is available on Pro, Max, Ultra, Team and Enterprise plans.